A `web_search_result_location` object ties a piece of Claude's answer to a web page. These objects sit in the `citations` array of `text` blocks, and on the Messages API the web search tool always has citations enabled. Each one gives the cited source's `url` and `title`, a `cited_text` excerpt of at most 150 characters, and an `encrypted_index` reference that must be sent back in multi-turn conversations.

```json
{
  "type": "web_search_result_location",
  "url": "https://en.wikipedia.org/wiki/Claude_Shannon",
  "title": "Claude Shannon - Wikipedia",
  "encrypted_index": "Eo8BCioIAhgBIiQyYjQ0OWJmZi1lNm..",
  "cited_text": "Claude Elwood Shannon (April 30, 1916 – February 24, 2001) was an American mathematician..."
}
```